A woman who runs a small pottery studio has had the same website for years. She suspects that some links to old class schedules go nowhere and that a few photos of her glazes no longer load, but she has no patience for clicking through every page.

Broken Link Checker, a plugin listed in the Claude marketplace, is made for this job. A plugin here is an add-on for Claude, and this one finds the broken links and missing images of a website and returns a short list of repairs. It works at two scales: the whole site, or a single page. She could check only the gallery page that worries her most, or the entire site.

To get it, she opens the listing at https://claude.com/marketplace/plugins/broken-link-checker and selects "Add to Claude", which opens in a new tab.